A game studio generates character dialogue through Google Cloud. The team points its script at Claude Opus 5.6, model ID `claude-opus-5-6`, and every request comes back with a 403 error, even though the calling identity has the Agent Platform User role and a working login.

A project-level condition is worth checking here. On Claude Models on Google Cloud (Google managed), Claude Opus 5.6 can be called only from a project that meets one of two conditions: data sharing is turned on, or zero data retention has been approved for that model. When neither holds, requests return a 403.

The studio can clear this cause by turning on data sharing for the project or by obtaining the zero data retention approval for Claude Opus 5.6. Either one satisfies the requirement, and rewriting the request body does not address it.